A game studio's agent has a `bake_lighting` tool that runs for minutes. To trim requests, the developer rebuilds the `tools` list at each step and removes entries the agent seems done with, including `bake_lighting` right after Claude calls it.

That habit conflicts with async tools on the Claude Messages API. An async call is one whose first result is a `tool_result` with `status: "running"`, with the final result sent later. A call can be async only if its tool is a custom tool that the request defines, and a call whose tool the request no longer defines can't be async. The studio should keep this definition in `tools`, next to the wait tool that Claude uses to pause for results:

```json
"tools": [
  { "name": "bake_lighting", "description": "Bake a level's lighting. Takes minutes.",
    "input_schema": { "type": "object", "properties": { "level": { "type": "string" } }, "required": ["level"] } },
  { "type": "wait_20261101", "name": "wait" }
]
```